**`/product-legal:matter-workspace close <slug>`**

`close` archives a matter, meaning one client engagement's workspace folder, in the product-legal plugin of Anthropic's claude-for-legal repository. The matter-workspace skill instructs Claude to confirm that `matters/<slug>/` exists, append a "Closed" entry with today's date to `matters/<slug>/history.md`, and move the folder:

```
matters/<slug>/ → matters/_archived/<slug>/
```

When the matter being closed was the active one, Claude also sets the `Active matter:` line in the practice-level CLAUDE.md (the plugin's practice profile) to `none — practice-level context only`.